Whether an organization can retrieve its Claude activity events, chats, and files by program depends on what kind of customer it is. Enterprise plan organizations qualify for the Compliance API, and so do Claude Platform customers in Claude chats. If the organization runs on one of Anthropic's dedicated government deployments, for example Claude for Government, a separate Compliance API is the one it uses.